An operations lead at a video-captioning service sees objects being deleted from the customer-held S3 bucket used with Claude, and wants to tell which Anthropic job made each delete.

The roles in the Enterprise Frontier Safeguards (EFS) CloudFormation template help here, because each accepts only an `sts:SourceIdentity` that names its purpose:

| Role | Accepted source identity |
|---|---|
| ingest | `anthropic-efs-ingest` |
| read | `anthropic-efs-read` |
| media-erasure | `anthropic-efs-purge` |
| verify | `anthropic-efs-verify` |
| maintenance | `anthropic-efs-maint-manifest`, `anthropic-efs-maint-rewrite`, `anthropic-efs-maint-reclaim`, `anthropic-efs-maint-backstop` |

The media-erasure identity says `purge`, unlike its role name, and maintenance has four identities. The trust policies check these values for both `sts:AssumeRole` and `sts:SetSourceIdentity`.

To record each delete a role makes, the lead turns on CloudTrail data events for the bucket. An event names the role and its source identity. Lifecycle expiry does not appear in those events.